**The `context` field in a `prompt.submit` hook**

`context` on a `prompt.submit` event carries text that only Claude reads. A Claude Code mod's hook adds to it by passing a copy of the event `e` to `next`, the next handler:

```javascript
return next({ ...e, context: [...(e.context ?? []), extraText] })
```

Spreading `e.context ?? []` first preserves whatever an earlier hook added. The user's message looks the same in the transcript.